# What a beta header unlocks: the case of Managed Agents outcomes

Claude Platform makes some capabilities reachable before they join the standard API. Experimental features and new model capabilities of this kind are accessed through a *beta header*, a named value sent with a request. Outcomes in Claude Managed Agents are one such feature.

An outcome describes the end result a session should produce and how its quality is measured. A separate grader checks the work against a rubric, which is a markdown document of scoring criteria, and the agent revises until the target is met or it runs out of iterations. A developer starts one by sending an event to the session:

```json
{
  "type": "user.define_outcome",
  "description": "Build a DCF model for Costco in .xlsx",
  "rubric": { "type": "file", "file_id": "file_01..." },
  "max_iterations": 5
}
```

Three properties describe where the feature stands.

**The API.** Outcomes are supported through the Managed Agents API. Its support entry shows the status Beta and the model coverage "All models".

**The header.** Exactly one beta header is listed as required: `managed-agents-2026-04-01`. No second header specific to outcomes appears alongside it.

**The reach of the beta label.** Beta status holds on every model. A session on `claude-opus-5-5` and a session on `claude-haiku-4-5-20251001` both use outcomes as a beta feature, so model selection cannot move a project to a non-beta version of it.

Students sometimes read "All models" as a sign of general availability. The phrase answers a question about coverage, and the Beta status in the same entry answers the question about maturity.